To save each reply, a podcast research tool joins the streamed text fragments into one string and stores that string as the assistant's turn. This home-made method loses anything that isn't text.

With threshold compaction enabled, the loss matters. This beta Messages API feature summarizes older context into a `compaction` block, and that block must return on later requests for the conversation to continue with the shortened prompt. The Python SDK accumulates the full message during streaming, and `stream.get_final_message()` provides it:

```python
with client.beta.messages.stream(
    betas=["compact-2026-01-12"],
    model="claude-opus-5-6",
    max_tokens=16000,
    messages=messages,
    context_management={"edits": [{"type": "compact_20260112"}]},
) as stream:
    for event in stream:
        if event.type == "content_block_delta" and event.delta.type == "text_delta":
            print(event.delta.text, end="", flush=True)

    message = stream.get_final_message()
    messages.append({"role": "assistant", "content": message.content})
```

The fragments still serve the live display. The history is built from `message.content`, which includes any `compaction` block along with the text.